**Q: Every Claude rate limit entry has a top-level `id`, so that's the obvious primary key for my catalog of groups. Any reason not to use it?**

Yes: in the Rate Limits API, the entry's own `id` differs for each organization, so it doesn't identify a group in a stable way. Use the `id` inside the `group` object, the one with the `rlg_` prefix. It never changes, and it is the same in every organization and on every workspace override, so it works for joins across organizations or against your own catalog.

The other candidates fail too. The `models` list changes when Anthropic moves a model between groups. The `display_name`, such as `Claude Sonnet 4.x`, is a display-only label that might change, and it exists only on `model_group` entries.